Mei asked Claude, in Claude Desktop's Code tab, to add a command-driven SSH connection to her settings file. The edit failed with `Unrecognized field: sshHostCommands`, even though the file was valid and her terminal's Claude Code was recent.

Before Claude Code v2.1.307, the Edit tool refused a change that added the `sshHostCommands` key to a valid settings file. In Desktop, the version that counts is the Code tab's Claude Code version, not the one in her terminal, which explains the mismatch.

On those older versions, Mei can add the key in a text editor, and Claude Code loads a file that holds it. With `acme-dev create` standing for her own tool:

```json
{
  "sshHostCommands": [
    { "id": "devbox", "name": "Dev box", "command": "acme-dev create" }
  ]
}
```

The connection itself needs Claude Desktop v3.6556.0+ on macOS or Linux, or v4.16336.0+ on Windows, signed in with a Claude account.